Three editors at a news publisher report different symptoms after uploading style-guide packs to claude.ai. One pack can't be used moments after upload, another stays blocked after its check finished, and a third works but shows a notice.

The publisher is a Claude Enterprise organization with **Plugin security scanning** turned on, which automatically scans custom Agent Skills that members upload or edit in claude.ai and Claude Cowork. The scan's state decides whether a Skill is usable:

- A Skill whose scan hasn't completed is blocked from use.
- A Skill that fails the scan is blocked from use.
- A Skill that passes with a warning stays usable behind a caution notice.

The first editor is waiting on a result, and the third received a warning. The second can approach an organization owner, or a member whose custom role can manage **Libraries**. Either can allow some Skills that failed the scan.